**How to Add a Sample Python MCP Server for Testing an MCP Tunnel**

An MCP tunnel on Claude Platform (research preview) needs at least one running MCP server that the Docker Compose host can reach at the addresses listed under `routes` in the proxy configuration. A small Python server fills that role when you have nothing else to test with.

1. Create the deployment directory. The tunnel containers run as non-root UID `65532` and need write access to `data/`:

```bash
mkdir -p mcp-tunnel/{config,data}
cd mcp-tunnel
sudo chown 65532:65532 data
```

2. Save this as `hello_server.py` in `mcp-tunnel/`:

```python
from mcp.server import MCPServer

mcp = MCPServer("hello-server")


@mcp.tool()
def hello(name: str = "world") -> str:
    """Say hello to someone."""
    return f"Hello, {name}!"


if __name__ == "__main__":
    mcp.run(transport="streamable-http", host="0.0.0.0", port=9000, stateless_http=True)
```

The decorator exposes `hello` as a tool, and the server listens on port 9000 over streamable HTTP.

3. Append a service under `services:` in `docker-compose.yaml`:

```yaml
  hello-mcp:
    image: python:3.13-slim
    working_dir: /app
    volumes:
      - ./hello_server.py:/app/hello_server.py:ro
    command: sh -c "pip install --quiet mcp && python hello_server.py"
    restart: unless-stopped
```

4. Point a route at it in `config/mcp-proxy.yaml`. The `routes` field maps a subdomain to an upstream URL:

```yaml
routes:
  echo: http://hello-mcp:9000
```

5. Confirm the host's outbound access before starting. It must reach `api.anthropic.com` on 443 TCP and the tunnel edge on 7844, over both TCP and UDP.